**Deploying one local MCP server to Windows, macOS, and Linux**

An administrator who rolls out a local MCP server through a single Claude Desktop on 3P configuration has two jobs. One is placing files: the server's program, its helper, and its scripts must sit in folders that only administrators can modify. That covers every file named by `command`, `envHelper`, or `args`, plus any script named by `envHelperArgs`. The other job is splitting values by system. The `stdio` entry in `managedMcpServers` keeps the Windows settings for `command`, `envHelper`, and `args`, while macOS and Linux get theirs from `platformOverrides`.